**Dual-write architecture of the Claude Agent SDK session store**

Dual-write is the way the Claude Agent SDK, in TypeScript and Python, records transcripts when a `SessionStore` is attached. A `SessionStore` is an adapter that mirrors session transcripts to a backend you control. The first write comes from the Claude Code subprocess, which puts transcript entries on local disk. The second comes from the SDK, which then forwards those entries to the store's `append()` method.